Sending a dozen Slack reminders at once through Anthropic's Regulatory Counsel plugin still needs the user's approval. A preview such as "you're about to send 12 DMs", followed by a wait for yes, counts as confirmation, while a batch that goes out silently breaks the requirement. Owners are spared repeated nagging because the time of each reminder is written into the tracker. Both provisions belong to the reminder logic of the regulatory-legal gap-surfacer skill.